**The Introduction of a generated protocol and its Study Rationale**

The clinical-trial-protocol skill belongs to Anthropic's healthcare plugin, published in the GitHub repository anthropics/healthcare. It is a Claude Code skill that drafts preliminary clinical trial protocols for drugs or medical devices. In Step 2, Clinical Protocol Foundation, the skill tells Claude to write Section 2 of the protocol, the Introduction, at a target of about 400 lines. Those lines are shared among three subsections: 2.1 Study Rationale receives 50, 2.2 Background receives 250, and 2.3 Risk/Benefit Assessment receives 100.

The Study Rationale runs to between two and four paragraphs and moves through four themes in a fixed order: the clinical problem, the evidence gap, why the study is being done now, and the study's impact.

The clinical problem comes first. Here the protocol describes the disease through its epidemiology, prevalence and incidence, names the current standard of care, and sets out where current treatments fall short, whether through efficacy gaps, safety issues or access problems. The evidence gap follows, stating what remains unknown or poorly understood, the specific question this study answers, and why the question has not been studied adequately before.

A paragraph headed "Why This Study Now" then points to recent developments that make the work timely, such as a newly available intervention, a new understanding of the disease or recent FDA guidance. It also gives the preliminary evidence behind the approach, drawn from preclinical data, pilot studies and similar trials. The last theme, impact, explains what the study contributes to the field, how its results will inform clinical practice or regulatory decisions, and what future research it will enable.

The skill's README warns that its output is a preliminary protocol only and does not constitute official FDA or IRB determination or approval.